**Removing a jurisdiction from an Employment Counsel profile**

State-specific flagging is lost if a jurisdiction in Anthropic's Employment Counsel plugin is set to `[Not configured]`. For that reason a user who wants to "remove" a state should hear about this consequence and be offered the label `[Not currently staffed — retain rules for re-entry]`. Deleting a profile section outright is ruled out. These instructions to Claude are among the guardrails of the employment-legal `customize` skill in the repository anthropics/claude-for-legal.